Exported GA4 (Google Analytics 4) data and a live connection are both accepted inputs for one Claude marketplace plugin, so a user can choose either route. The live route runs through a bundled PaidSync connector. Before any change is made, the skills request the user's approval, according to the plugin's listing. These working modes belong to Google Analytics Skills by PaidSync.ai.